Enabling async tools on a scheduled Claude Managed Agents deployment (beta) means an app cannot count on a webhook to reveal tool calls that await approval. The remedy is polling: on a timer, list the events of sessions in the `running` state and answer every call marked `evaluated_permission: ask` once with `user.tool_confirmation`, denying it when no user rule applies. This timer is added alongside the event-listing webhook handler, whose URL is registered in Console and which responds to `session.status_idled`.